Explaining a challenge clearly and concisely, along with what one is trying to solve, is the skill that matters for a non-technical person using Claude Code, and knowing how to code is not needed. The suggested way in is to spot repetitive or automatable work and pick something very small and easy first. This advice comes from Anthropic growth marketer Austin Lau, whose own first Claude Code project was a simple calculator app.